**Q: Importing MCP servers from Claude Desktop into Claude Code on WSL. Some didn't come over. Why?**

Those servers were probably skipped on purpose. Claude Code 2.1.333 (November 30, 2026) changed this command on WSL:

```
claude mcp add-from-claude-desktop
```

After the change, it skips two kinds of servers: those with values that look like Windows paths, and those with values that use unset variables. It names the servers it skips, so read the output to find the missing ones and then look at their values for either pattern.

The release also made the command say which config file it imports from. If the imported list is not the one you expected, check that file first.